When a Slack member connects a Claude account in a Claude Tag workspace, Claude runs checks such as looking at the domain of the member's email address. That requires reading the email on the member's Slack profile. Having this access links nothing automatically, and the Connect step in Slack remains something the member performs. The scope the Claude app requests for reading the profile email is `users:read.email`.